**We run several datasources in Grafana and I'm curious what Claude could do with them through the marketplace plugin. Are there tools for that?**

There are. Datasources are one of the areas named in the description of the Grafana MCP Server, the Claude marketplace plugin on claude.com that gives access to Grafana dashboards, datasources, alerting, and more. Its datasource tools include `create_datasource` and `check_datasources_health`. Going by the names, `create_datasource` makes a new datasource, while `check_datasources_health` checks the health of datasources. Note the difference in form: the creation tool uses the singular "datasource", and the health tool uses the plural "datasources". The plugin is added to Claude with the "Add to Claude" button on its listing.